# Troubleshooting: wrong request signatures after upgrading Anthropic.Bedrock (C#)

**Symptom.** An application uses the Anthropic C# SDK's Anthropic.Bedrock package with its own implementation of `IAnthropicBedrockCredentials`. After an upgrade to 1.1.2, requests that contain non-ASCII text get a wrong signature.

**Cause.** Version 1.1.2 (2026-12-09) was a performance release that allocated less memory for large image and PDF requests. In that release, request bodies stopped escaping `+`, `<`, `>`, `&`, `'`, backticks and most non-ASCII text as `\uXXXX` sequences. The meaning of the JSON did not change, but its bytes did: a custom `IAnthropicBedrockCredentials` began to receive non-ASCII UTF-8 bytes. An implementation that hashes the body as ASCII text produces a wrong signature whenever such characters are present.

**Check.** Find the place where your credentials class hashes the request body and see whether it treats the body as ASCII text. Then test with a prompt that includes non-ASCII characters, because those are the requests that expose the fault.

**Separate this change from its neighbors.** An upgrade often crosses several 1.x releases at once, so identify which ones you crossed:

| Version | Date | What it changed |
|---|---|---|
| 1.0.0 | 2026-10-21 | Added support for API version 2026-10-21, marked as a breaking change |
| 1.1.0 | 2026-12-01 | Added support for Claude Managed Agents on Amazon Bedrock |
| 1.1.2 | 2026-12-09 | Changed request body escaping and reduced memory allocation |
| 1.2.0 | 2026-12-16 | Added token counting on the Bedrock client |

A team that moves from 1.1.0 to 1.2.0 to get token counting also passes through the 1.1.2 escaping change. A team that starts from a 0.x version additionally crosses the breaking change in 1.0.0 and should review it as a separate item.